Bucket access decides whether a self-hosted Claude Managed Agents server can still read files after it moves to a new Files API store. A store holds the contents of files, and each file remains in the first one that held it. If that first store was a bucket and the server still has access to it, the server keeps reading from it. The same isn't true of a directory, whose files return a `500` error until you change back. On self-hosted servers the Files API is in preview.